When an educator sets students a genuine problem from the discipline, one where working with an AI actually adds value, the assignment reflects how people collaborate with AI in the real world. Claude Academy's Teaching AI Fluency course treats this match between coursework and real practice as a key principle of assignment design and calls it authenticity.